Many independent pieces of work, preferably more than a single context window holds, are the condition for saving money by having a frontier Claude model plan while cheaper models execute. For jobs exceeding every context window, measured cost was roughly half that of the frontier model working alone, and the score was lower. Routine search saw average cost fall to around half, with a larger drop on the most expensive tasks, which amounts to tail insurance. The harder full set flipped that outcome. This design is the orchestrator pattern.